**`next_page` and `page` when listing events to rebuild runs**

`next_page` is the value you pass back as `page` when listing a session's events in Claude Managed Agents (beta), repeating until `next_page` is `null` (`None` in Python, `""` in Go) or missing. This paging is how a reconnecting client rebuilds the state of workflow runs, the executions of multi-agent programs the agent wrote. No endpoint lists runs, and a fresh stream connection delivers only events emitted after it opened. Narrow the listing with a `types` filter that has one entry per event type.